**Blocking pushes without losing the shell**

Andre manages releases for a Python library. He wants his Claude Code subagent to run tests and make commits but not push, so he puts `Bash(git push *)` in its `disallowedTools` field. Now the subagent can't run any shell command.

A `disallowedTools` entry with a specifier, the part in parentheses, still removes the whole tool from the subagent. Andre's entry took away all of Bash.

To keep Bash and deny specific commands, he deletes that entry and adds the Bash deny rule `Bash(git push *)` to `permissions.deny` in his settings. The subagent gets Bash back, with matching commands denied.

Two properties of the rule matter. It applies to the main conversation as well as to subagents, so Andre's main conversation is also denied those commands. And it matches the command text that Claude writes.